At a payroll software vendor, a coding agent uses Claude Fable 5.1 as the lead, the agent that plans the job and hands pieces to helper agents called subagents. Each handoff freezes the lead until the helper finishes, even when unrelated files still need editing.

The remedy is to stop forcing the lead to wait for each subagent. On coding tasks, letting a Claude Fable 5.1 lead continue while subagents run lowers the average time to completion. The vendor makes the tool that starts a subagent return immediately, sends each finished result to the lead in a later `user` message, and adds a separate tool that the lead can call to wait for a result. Some idle time will remain, because Claude Fable 5.1 still often waits even when it is free to carry on.